**Why do I still see old versions after Anthropic deleted an object?**

*Listing versions in our EFS bucket shows delete markers, with the earlier data sitting underneath. Did the deletion fail?*

It worked as designed. An Amazon S3 bucket used as customer-owned storage for Enterprise Frontier Safeguards (EFS, in beta) keeps object versions. When Anthropic's maintenance role, the IAM role used for this cleanup, deletes an object, the result is only a delete marker, and the old version stays in the bucket.

Permanent removal is the job of the bucket's lifecycle rules. They delete each old version for good at least 3 days later, and after that they remove the delete marker. Seeing markers and old versions for a few days is expected.